**Q: Calls with all three vendors this week. Can Claude help me work out what to ask them?**

Yes. After Claude has compared the vendor proposals, ask it in a follow-up prompt to turn its findings into a prep document for the meetings. Claude can draw questions from the unclear terms, missing information, add-on costs and potential concerns in the proposals. You can use those questions to negotiate better terms or to clarify points before you sign. For example:

```
I'm meeting with each vendor this week. Based on what you found in the proposals, what questions should I ask? Focus on the unclear terms, the add-on costs, and anything that needs clarification before we commit.
```